Anthropic's frontend-design skill, published in claude-plugins-official, gives Claude a step to take before it writes any interface copy. Claude should ask what the design needs to say, and then how that can best be said to help the person navigate the experience. The step follows from the skill's view that words are in a design to make it easier to understand and use.